`client.messages.create(..., stream: true)` does not stream in the Claude API Ruby SDK. Passing `stream: true` to `create` raises `ArgumentError`. Streaming has a method of its own in Ruby, `client.messages.stream`, and a request that should stream is sent through it with the usual message parameters:

```ruby
stream = client.messages.stream(
  model: :"claude-opus-5-6",
  max_tokens: 64000,
  messages: [{ role: "user", content: "Write a haiku" }]
)
```

No `stream: true` argument appears in this call.